**Overwriting stored token data after a refresh**

Code that replaces its whole stored record with each refresh response loses one value on a Claude Platform OAuth (beta) `billing:attribution` connection. A refresh response doesn't repeat the ID of the connection, which among token responses appears only in the authorization code exchange. The app needs that ID, for example `ocon_01HV9Z`, to end this specific connection by ID at the revocation endpoint. The field to preserve from the first response is `connection_id`.